**My script runs `claude -p` with `--json-schema`. If the output doesn't match the schema, does Claude Code keep trying forever?**

No, the attempts are capped. The `MAX_STRUCTURED_OUTPUT_RETRIES` environment variable sets how many attempts Claude Code allows when the model's response fails validation against `--json-schema` in non-interactive mode (the `-p` flag). Once that many attempts have failed without any valid output, the run fails.

The default is 5. Despite the word "retries" in the name, that number counts total attempts: the first one plus four retries. To allow eight attempts:

```bash
export MAX_STRUCTURED_OUTPUT_RETRIES=8
```

This cap also governs workflow subagents when their structured output fails validation.